**I assumed Doppel just runs the most capable model on everything. Is that how they choose?**

No, Doppel chooses models by testing them, and the answer varies with the workload. Per Anthropic's Doppel case study, the company's Applied Cyber team, made up of red-team and blue-team specialists, maintains two things for each main workload: a golden dataset of labeled examples and a sealed holdout set that models are never tuned against. For high-volume jobs such as alert triage, the team first sets an accuracy bar and then picks the model with the best cost-performance tradeoff. The most capable models are assigned to the hardest problems.